**`effort` on Fable, Mythos and Haiku models**

On the Claude API, `effort` (the control for how many tokens Claude spends on a response) is available through the Messages API and through Managed Agents for three Fable models: Claude Fable 5.2, Claude Fable 5.1 and Claude Fable 5. Four Mythos models have it too: Claude Mythos 5.2, Claude Mythos 5.1, Claude Mythos 5 and Claude Mythos Preview. The Haiku family contributes a single supported model, Claude Haiku 5.5.